# Design Principles of the interview-prep Skill

The interview-prep skill belongs to the human-resources plugin in Anthropic's GitHub repository anthropics/knowledge-work-plugins. In that plugin, a skill is domain knowledge that Claude uses automatically when it is relevant. This one creates structured interview plans that contain competency-based questions and scorecards, and its stated aim is to evaluate candidates consistently and fairly.

Five interview design principles sit at the head of the skill. Interviews should be structured, competency-based, evidence-based, run by a diverse panel, and scored.

The first three principles govern the questions. An interview is **structured** when all candidates for a role are asked the same questions. It is **competency-based** when the questions are mapped to specific skills and behaviors. It is **evidence-based** when it uses behavioral and situational questions. A behavioral question opens along the lines of "Tell me about a time...", while a situational question opens along the lines of "How would you handle...".

The last two principles concern who judges the answers and by what method. A **diverse panel** is recommended on the ground, in the skill's words, that "Multiple perspectives reduce bias". The **scored** principle is stated in five words: "Use rubrics, not gut feelings". A rubric here means a written scale that describes what each level of performance looks like, so interviewers rate a candidate against those descriptions instead of relying on a general impression.